Support leads at a climbing gym membership platform keep asking which repositories Claude can edit from Slack and which it can only look at. A developer plans a small Python script and expects to make one call per access level.

One call is enough. In the Claude Tag API, a beta for Claude Enterprise organizations only (header `experimental-claude-tag-2026-10-21`), those repositories belong to a Claude Tag Bundle, which grants GitHub access wherever it is attached in Slack. Retrieving by Bundle ID returns both lists:

```python
client = anthropic.Anthropic()

result = client.beta.organization.claude_tag.bundles.repositories.retrieve(
    "capp_011CZkZjLP1cWxj5EtMmdgbq"
)

print("Write:", result.repositories)
print("Read-only:", result.read_only_repositories)
```

`result.repositories` holds the write access list, and `result.read_only_repositories` holds the read-only list. The script needs an Enterprise Admin API key in `ANTHROPIC_API_KEY` with the `read:claude_tag` scope.